Ingrid, a technical writer, was asked to review a developer's Claude Code slash command before release. She noticed a path pointing at his home folder and no usage examples, and she wants a complete list to review against.

Two categories of the pre-release checklist in the marketplace-considerations reference, from the plugin-dev plugin's command-development skill, fit her review. User Experience concerns what an unknown user meets, and Distribution concerns whether the command is ready to ship:

```markdown
User Experience:
- [ ] Clear description
- [ ] Helpful error messages
- [ ] Examples provided
- [ ] First-run experience good
- [ ] Documentation complete

Distribution:
- [ ] No hardcoded paths
- [ ] Dependencies documented
- [ ] Configuration options clear
- [ ] Version number set
- [ ] Changelog updated
```

The home-folder path fails "No hardcoded paths", and the missing samples fail "Examples provided". She can then check the description, error messages, first run, documentation, dependencies, configuration options, version number and changelog.